Which AWS IAM permission does a vault request need on Claude Platform on AWS? Making a vault with `POST /v1/vaults` requires `aws-external-anthropic:CreateVault`, and enumerating vaults with `GET /v1/vaults` requires `ListVaults`. Archiving a whole vault (`POST /v1/vaults/{id}/archive`) is governed by `ArchiveVault`, and removing it (`DELETE /v1/vaults/{id}`) by `DeleteVault`. Changing the vault with `POST /v1/vaults/{id}`, or writing to any credential stored inside it, comes under `UpdateVault`. All of these names share the `aws-external-anthropic` prefix.